**The `while` condition of a hand-written Claude agent (Python SDK)**

`while response.stop_reason == "tool_use":` is the test that keeps a hand-written Claude agentic loop going. A `stop_reason` of `"tool_use"` means the response is asking your code to run a tool. Each pass executes the requested tool or tools, adds the results to the history, and asks Claude to continue. Any other value ends the loop.

```python
while response.stop_reason == "tool_use":
    # run the requested tool(s), then append the results to messages
    response = client.messages.create(
        model="claude-opus-5-6",
        max_tokens=1024,
        tools=tools,
        messages=messages,
    )
```